**My understanding is that with the Claude for Legal gallery artifacts, Claude does a first pass and a lawyer still makes the call. Is that right? And do I have to load my own files just to see how one works?**

The first part is right. In the workflow Anthropic describes, a legal professional brings their own documents and sources, Claude completes the first pass, and a lawyer applies their judgment to the results. Each answer or output carries a link to its source.

You don't need to load files to try one. Every artifact in the Claude for Legal gallery opens with an example, so a legal professional can see how the work comes together before adding their own data and connectors.